The chat panel in a property management tool is showing raw objects, since the developer printed every update that arrived. Landlords should see only the words the assistant wrote.

In a Claude Managed Agents (beta) session, the agent's text arrives in `agent.message` events on the event stream. Each has a `content` list of blocks. The client loops over `event.content`, keeps blocks whose `block.type` is `"text"`, and reads `block.text`. In the Python SDK, with `stream` opened by `client.beta.sessions.events.stream(session_id)` and a user message already sent:

```python
for event in stream:
    match event.type:
        case "agent.message":
            for block in event.content:
                if block.type == "text":
                    print(block.text)
```

Replacing `print` with the panel's own display function puts the text in front of the landlord. Tool calls come separately as `agent.custom_tool_use` events, and status changes as events like `session.status_idle`.